A bookstore's chat assistant needs to receive new instructions partway through a chat, for example when a sale begins. Before adopting a new request shape, the developer fills in a routine checklist: does it work on the current model, and how is the data handled?

The fitting Claude Platform feature is mid-conversation system messages, sent to `/v1/messages` as `role: "system"` entries in `messages`. They are available on select models only, so the model needs checking. If it lacks support, the options are migrating to a supported model, such as Claude Sonnet 5.5 on the Claude API, or using the top-level `system` field.

For data handling, the feature is eligible for zero data retention, with restrictions applying to Covered Models, and eligible for HIPAA readiness. The messages flow through the standard inference path, and nothing is stored server-side after the response.